"Show me how Claude was set up last March, and who touched it since," says the operations director of a catering company. Her developer looks for a way to request past Claude Enterprise settings.

The Compliance API's effective organization settings endpoint, `GET /v1/compliance/organizations/{org_uuid}/settings`, can't answer that. It reflects the state at read time, and nothing is snapshotted. Each question has its own place:

- **What is enforced now:** the effective organization settings endpoint.
- **Who changed what, and when:** the Activity Feed, where changes to most of these settings surface as events.
- **Current results of Anthropic's recommended security controls:** Security posture in the Compliance API.

For the director's request, the developer turns to the Activity Feed, telling her that it covers most of these settings and not necessarily all. Point-in-time copies for future comparisons would have to be responses that he saves himself.